Windows, Linux and macOS are the three operating systems for which Anthropic offers its coding product, Claude Code. A developer checking whether a machine is covered will find all three listed as available on the product page. On any of them, Claude Code is the tool to which a user hands work such as a bug fix, a test or a migration lasting several days.